**I'm an Owner at a ZDR org. What are the steps to get Claude Science running for my researchers?**

With zero data retention (ZDR) for Claude Code, Claude Science (in beta) runs in Cowork on members' own computers rather than in chat.

1. As Owner, confirm that Cowork is on, open **Organization settings > Claude Science**, choose **Set up**, and switch on **Members' computers**.
2. Each member adds **Claude Science** from **Plugins** or **Customize** in the sidebar. They can skip this if an Owner installed it for them.
3. Members begin a Cowork task in the Claude desktop app, which must be version 19.28495.1 or later.

This path is closed if HIPAA compliance is also enabled or a customer-managed encryption key covers only some workspaces. ZDR doesn't cover Cowork sessions.